**Q: Claude Code can pick up my old sessions, so it must be saving them somewhere on my laptop. Where are they, and for how long?**

Claude Code clients store session transcripts locally under this directory, which is what makes session resumption possible:

```
~/.claude/projects/
```

The transcripts are stored in plaintext and kept for 30 days by default. To lengthen or shorten that period, adjust the `cleanupPeriodDays` setting.

There is one exception: transcripts of sessions that were started, or most recently continued, in Claude Desktop or Cowork are exempt from that limit by default. This local caching is distinct from Anthropic's own retention of Claude Code data, which depends on your account type and preferences.